**If I follow `next_page` long enough, can one Claude analytics query walk through six months of usage?**

Paging won't stretch the range. It delivers more rows from the period you asked for, and that period is capped: one request to the beta Usage and Cost Analytics API (`/v1/organizations/analytics/usage` or `/v1/organizations/analytics/cost`) may span 31 days at most.

For six months, split the period into windows of 31 days or less, for example one calendar month each, and send a separate request per window, paging through each one.

The cap is tighter at minute resolution. With `time_bucket_width` set to `1m`, a request can cover no more than 24 hours, so a week of minute-level data takes seven requests.